**Deciding who may share a screen in a Zoom Video SDK web session**

A host has three choices for screen sharing: open it to anyone, keep it to the host alone, or allow one sharer at a time. In the Zoom Video SDK for Web these correspond to `SharePrivilege.Unlocked`, `SharePrivilege.Locked` and `SharePrivilege.OneParticipant`, values of an enum that comes from the `@zoom/videosdk` package. Only the host can apply one, by passing it to `setSharePrivilege` on the media stream (`stream`). The setting in force is read with `stream.getSharePrivilege()`, as the Zoom plugin's screen-share guide (anthropics/knowledge-work-plugins) shows.

```javascript
import { SharePrivilege } from '@zoom/videosdk';

await stream.setSharePrivilege(SharePrivilege.OneParticipant);
```